**Choosing an SDK that reaches MCP version 2026-07-28**

A developer whose Model Context Protocol (MCP) server runs on `@modelcontextprotocol/sdk` 1.x is limited to specification version 2025-11-25. On that version and earlier ones, a server can't rely on Claude to show forms or links, the elicitation requests that ask the person for input during a tool call. Targeting version 2026-07-28 means using a different SDK: either `@modelcontextprotocol/server` 2.x or, for a Python server, `mcp` 2.x.